Self-hosted sandbox workers differ in two runtime details on Claude Models on Google Cloud (Anthropic managed), where self-hosted sandboxes are in beta. The first is sign-in: the worker presents Google Cloud credentials, and an environment key is not the authentication method. The second is a limit on sessions: those the worker runs can't use memory stores. A design that depends on memory stores doesn't fit a self-hosted sandbox on this platform.